A graduate student downloaded Anthropic's computer-use-best-practices demo from the claude-quickstarts repository last week. He is unsure whether he finished installing everything or whether his terminal is using the right Python setup.

The demo's `first-run` skill, a file of instructions for Claude to guide a new user's first run, starts its environment check with this question. It confirms that a virtual environment is active and the dependencies are installed by running:

```bash
python -c "import computer_use, playwright; print('ok')"
```

The line imports the demo's `computer_use` package and `playwright`, then prints `ok` when both load. If the import fails, the skill tells Claude to point the user to the **Installation** section of `README.md` and stop, so the walkthrough goes no further at that point.